**Can a picture or a webpage really hijack a computer use agent? I'd like to leave mine running unattended.**

It can be affected, yes. Jailbreaks and prompt injection (instructions planted in content the model encounters) can reach Claude's computer use tool as they can any frontier AI system. Instructions embedded in webpages or in images are among the routes, so apply Anthropic's security precautions for computer use.

Unattended running has limits as well. Always review and verify the actions Claude takes and the logs of those actions. Two categories of work shouldn't go to Claude without human oversight: tasks that require perfect precision, and tasks that involve sensitive user information. If your agent's job falls in either category, keep a person supervising it.